Researchers who need to decide which therapeutic drug targets deserve attention, judged by how those targets are associated with a disease, can do that work in Claude. Looking through supporting data, ranking candidate targets and assessing disease links all go faster when Claude has access to the Open Targets Platform, and the integration that supplies this access is the Open Targets connector.